**Briefing: what customer-inquiry-intake reads and what it needs**

*The plugin.* Claude for Manufacturing is published in Anthropic's GitHub repository anthropics/claude-plugins-official. Its skills handle plant tasks including make-to-order quoting, nonconformances and 8Ds, breakdown diagnosis and the morning numbers. Anyone evaluating it should note the status in its README: a reference implementation, not actively maintained or monitored, closed to contributions, and provided AS IS without warranty.

*Connectors.* The customer-inquiry-intake skill, which processes customer requests for quotation, requires none. It runs on a pasted email or an uploaded PDF. It can additionally read two kinds of system:

- Microsoft 365, for mail, attachments and document libraries.
- The plant's ERP (enterprise resource planning) system, either Oracle NetSuite or Infor M3, for closed-work-order actual cost and quote history.

The two ERPs differ on one point. Infor M3 gives no prior quotes, so a plant using it gets them from documents alone.

*Plant data.* Both the capability profile and the constraint set live in `## Plant context`, and the profile is captured during `onboarding`. What comparable earlier jobs really cost is taken from the actual-cost columns of `production_work_orders` in the dataset.

*First action.* Before working on an inquiry, Claude locates the plant setup with a shared script:

```
python3 -I <this skill's folder>/../../shared/scripts/plant_setup.py find
```

The skill instructs Claude to run it from the task's own folder and never to `cd` into the plugin. Claude then does the `setup_page_first` step, reads the profile found at `profile_path`, and reads any rate at `rates_path`.